The athletedata plugin lets Claude examine every workout in detail, according to its listing in the Claude marketplace. The details named are laps, heart rate, power and pace, zones, personal records, FTP (functional threshold power), VO2max (maximal oxygen uptake) and power or pace curves. Claude answers questions about them from the user's own data.